**Q: Our marketplace keeps each plugin entry in its own JSON file. Does validate-plugins have rules just for that layout?**

It has two. The `validate-plugins` action in anthropics/claude-plugins-community calls this layout a per-file repo, and invariants I6 and I7 apply only there. I6 requires the filename and the entry name to agree: `plugins/<x>.json` must have `.name == "x"`. I7 requires that a PR not edit the assembled `marketplace.json` directly. Setting the `entries-dir` input enables both rules:

```yaml
        with:
          marketplace-path: .claude-plugin/marketplace.json
          entries-dir: .claude-plugin/plugins
```

The input defaults to `""`, so a repository that leaves it unset is not checked against I6 or I7.